**What the tail of `messages` holds after the mode ends**

A user asks for a brief summary just after multiagent fan-out was switched off. In Anthropic's orchestration mode example (Claude API, Python SDK, `claude-opus-5-6`), the request then ends with these two entries:

```python
{"role": "user", "content": user_input},
{"role": "system", "content": MODE_EXIT},
```

The order is the same for the entry text and for the refresher. A system message inside the conversation has to follow a user turn, and appending it last leaves everything cached earlier intact. `ModeAgent.turn` builds this order by appending the input, then extending the list from `_due_system_messages()`. Model and platform support for mid-conversation system messages must be checked first.